Claude Docs gives a team a place to write up Claude Science results together. Ask Claude for a doc with a request such as "Turn these results into a Claude Doc I can share with my lab." Then open the doc and select **Share** to invite people. Those with edit access can write at the same time, leave comments, and ask Claude for changes.